`type_`, with a trailing underscore, is the method that implements the `type` member in a browser toolset driver for the Anthropic TypeScript SDK. The member of the beta `browser_toolset_20260801` is named `type`, but a subclass of `BetaAbstractBrowserToolset20260801` overrides `type_` to support it. Since any member left un-overridden is sent to the API as `enabled: false`, a driver needs this exact method name for `type` to be enabled.